**Q: I've built models for years and sometimes paste in a total as a value to save time. Does Anthropic's datapack-builder skill allow that?**

It doesn't. Rule 6 of the datapack-builder skill, in Anthropic's Investment Banking plugin, is headed "Use formulas for all calculations → Never hardcode calculated values." Every subtotal, total, ratio and derived metric in the workbook must be a formula rather than a typed or pasted number. The skill gives two reasons: formulas ensure accuracy, and they allow for dynamic updates. Hardcoded values still have a place as inputs, such as historical data and assumptions, but anything calculated from those inputs has to be formula-based.